**Q: My students' class debates tend to turn into me steering everyone to the answer. How does Anthropic's lesson-plan skill handle the discussion part of a high school science lesson?**

For grades 9–12, the `k12-lesson-plan-creation` skill sets aside 15 minutes for Scientific Argumentation, and the talk runs student-to-student. The teacher probes and does not direct. Students cite specific data and quantitative evidence, and the class surfaces competing explanations or models and evaluates them. One question is required: "What evidence would make you change your mind?" The class also always debriefs the quality of the argumentation as well as its content. The skill's sample debrief prompts are "Did we distinguish between a claim and evidence? Whose idea changed because of someone else's evidence?"